A sales development rep has just been assigned to open up the London market and has no existing relationships there. She types to Claude, "Find fintech companies in London I haven't talked to".

That sentence appears as an example in the Prospector usage guide of the Common Room plugin, a partner-built plugin in anthropics/knowledge-work-plugins. The guide maps it to `ProspectorCompany` as the likely object type. It does the same for "Find new companies matching our ICP", where ICP means ideal customer profile. `ProspectorCompany` records are net-new companies drawn from Common Room's external data graph, with fields such as industry, size and location. Both requests ask for new companies, which is why this type fits. The alternative, `Organization`, covers accounts that are already in the Common Room workspace.